**Writing the handler for Claude's wait tool. What string should go back in each situation, and what number do I use if I answered instantly?**

For async tools on the Claude API, Anthropic recommends three strings that tell Claude how the wait ended. The API doesn't validate them. Choose by looking at the message that carries the answer:

- It includes a late result, whether running or final: `A result arrived.`
- It includes none, and a call is still running: `No news. The wait ended after {seconds} seconds.`
- It includes none, and no call is left running: `No call is running.`

Replace `{seconds}` with the whole seconds you held the wait call, meaning left it unanswered. An instant answer wasn't held at all, so the number is `0`.